# Briefing: Workspace settings with permanent or binding effects

The Anthropic Terraform provider (public beta) exposes Workspace settings through its `anthropic_beta_workspaces` data source. Some of those settings cannot be reversed, and others place rules on later use.

**The encryption key is write-once.** `external_key_id` is the ID of the customer-managed encryption key (CMEK) configuration for a Workspace, and when it is set, the Workspace's stored data is encrypted with the referenced key. The organization must have CMEK enabled before the field can be set, and the key configurations themselves come from the External Keys API. After a key has been attached, it can be neither detached nor replaced. Rotation takes place on the cloud KMS, where the underlying key is rotated while `external_key_id` keeps its value.

**The storage region is fixed at creation.** Within the `data_residency` attribute, `workspace_geo` names the geographic region for Workspace data storage. Its only available value is "us", and it is immutable once the Workspace exists. Two sibling attributes concern inference. `default_inference_geo` is "global" or "us" and applies when a request omits the parameter. `allowed_inference_geos` lists the permitted inference geos, and the API value "unrestricted", which allows all geos, shows up in Terraform as the one-element list `["unrestricted"]`.

**An attached user profile binds every request.** `user_profile_id` is null for a Workspace with no profile. Where it holds an ID, each inference request through that Workspace has to name the profile.

**One tag prefix is off limits.** `tags` are string key-value pairs that users define, and a key is not allowed to start with `anthropic`.